**A perfectly harmless prompt got declined by the Claude API. What am I supposed to do with it?**

Send it to a different model. A declined request comes back as a refusal (a 200 response whose `stop_reason` is `refusal`), and for a benign request the remedy is a retry on another model. Three routes get you there:

- **Server-side fallback**, where the retry is handled on the server.
- **Client-side fallback**, where middleware in your client handles it. That middleware covers only calls to the beta Messages methods.
- **Your own retry code**, which detects the refusal, sends the request to a second model, and keeps the conversation on that model.

Whichever route you choose, the retry goes to a model other than the one that declined.